**Any gotchas writing pattern rules over transcript text in an Inference hooks server?**

Line anchors and multi-line patterns are the main one. The API can add short text for Claude to the transcript that your AI security server receives (Inference hooks are Claude Enterprise only). Examples are a header in a tool result and a prefix on every line of late output from async tools, where an application sends a tool's output after the conversation has moved on. A rule tied to the start of a line, or spanning several lines, can miss that output.

Match inside a line where you can. In Python, with `content` from a `tool_result` block:

```python
lines = content.splitlines()
fragile = any(line.startswith("deploy failed") for line in lines)
safer = any("deploy failed" in line for line in lines)
```